Reviewing a pull request, Gustavo notices that a teammate's HTTP helper calls the Plugins API with a beta header on some requests and without it on others. He wonders whether the version that changes a catalog's install default is broken.

On the Update Plugin Marketplace endpoint, `POST /v1/organizations/plugin_marketplaces/{marketplace_id}`, the header `anthropic-beta: ce-plugins-2026-09-01` is optional: the endpoint accepts it but does not demand it. The condition is that a request leaving it out must include `anthropic-version`. Gustavo's check is simple: wherever the beta header is missing, the version header has to be present, for example:

```bash
-H 'anthropic-version: 2026-10-21'
```

A call with neither header does not meet the requirement. The endpoint also needs an Admin API key with the `write:plugins` scope and works only for Claude Enterprise organizations without HIPAA readiness enabled.